Wen, a QA engineer, keeps a scratch file of long prompts beside her terminal. An hour ago she wrote a careful request about flaky checkout tests and forgot to paste it there. She remembers it mentioned "checkout", but dozens of prompts have gone by since.

Claude Code keeps a prompt history, and Ctrl + R starts a reverse search through it. Wen presses Ctrl + R and searches for the checkout request instead of rebuilding it from memory. The up and down arrow keys also move through prompt history, but they scroll, which suits something recent better than a prompt buried far back. If the key behaves differently in her editor, the reason may be that Claude Code's shortcuts vary slightly by terminal and IDE. Pressing `?` in the session shows the exact list for her environment.